**Q: The first model called my tool, then refused mid-stream and a fallback model took over. I always answer a `tool_use` with a `tool_result`, so I should do that here too, right?**

Not for that call. In the Claude API's server-side fallback beta, the `fallback` block marks the handover between models. When you send the assistant turn back after a mid-stream refusal, remove any `tool_use` block that precedes the last `fallback` block, and don't send a `tool_result` for it.

Server tools follow a different rule. A `server_tool_use` block ahead of the last `fallback` block stays, along with its result, if it has one. With no result, it is left out. Blocks of either type that come after the last `fallback` block are kept.